**Plotting daily Claude spend, oldest day on the left. Which parameters do I need on the analytics cost endpoint?**

Four, besides the required `starting_at`. Here is the request to the beta Usage and Cost Analytics API:

```
GET /v1/organizations/analytics/cost?starting_at=<start>&ending_at=<end>&time_bucket_width=1d&order_by=time&order=asc
```

`time_bucket_width` sets the slice size and accepts `1m`, `1h` or `1d`. Once you set it, `ending_at` becomes mandatory. `order_by=time` arranges the rows as a time series, and its natural direction is newest bucket first, so `order=asc` is what puts the oldest day first.

Your plotting code also has to handle gaps: an empty bucket produces no row at all, so a quiet day is simply missing from the response. The same parameters apply to `/v1/organizations/analytics/usage`.